**After the `import` block: generating config for a Claude Tag channel**

*Q: I added an import block for a Claude Tag Slack channel. Do I now have to copy all its settings into HCL by hand?*

Terraform generates them. Starting from a block such as this one, which uses the channel's `slch_` ID:

```hcl
import {
  to = anthropic_beta_claude_tag_slack_channel.incidents
  id = "slch_011CZkZmRt4vNq8sHbYw2KdX"
}
```

run:

```
terraform plan -generate-config-out=channel.tf
```

The command writes a resource block holding the channel's stored settings to `channel.tf`. Read through the generated settings, then run `terraform apply`. Once that's done, you can delete the `import` block. These steps apply to Anthropic's Terraform provider, which calls the Claude Tag API, in beta for Claude Enterprise organizations.